The always-omitted cases for tool images in the MCP connector (beta), which connects the Claude Messages API to remote Model Context Protocol (MCP) servers, number four:

- The request lacks the `mcp-client-2026-11-21` beta header.
- The tool's result is an error.
- The model is Claude Mythos Preview, or Claude 4.7 or earlier.
- The deployment is a Microsoft Foundry one hosted on Azure.

In any of these, a `text` block replaces the image and the response carries on.